An institutional salesperson says her clients have never heard of the business that her firm is about to cover. She asks what visuals will explain the basics of who the company is.

The initiating-coverage skill in Anthropic's anthropics/financial-services repository assigns seven required charts to a report section called Company 101 in Task 4 (Chart Generation). Two are timelines: chart_05 Company Overview/Timeline and chart_06 Key Milestones Timeline. Three describe the business itself: chart_07 Organizational Structure, chart_08 Product Portfolio Overview and chart_09 Customer Segmentation. The last two place it in its market: chart_15 Market Size Evolution (TAM) and chart_16 Competitive Positioning Matrix.

All seven are built from the Task 1 company research document, which must be complete before charting starts.